**Choosing a fix for a blocked write in a Claude Code sandboxed command**

Start with the path that the command tried to write to, because the remedy under Claude Code's Bash sandboxing depends on it:

- A hidden credential folder, for example `~/.aws`, calls for running the command outside Claude Code.
- A protected path, for example `.git/config`, calls for editing the file outside Claude Code.
- Any other folder beyond the sandbox's writable folders can be opened for writing through a setting, and on Linux and WSL2 it has to exist.

For that last case, the folder goes in the `sandbox.filesystem.allowWrite` list.